# Design note: moving the Claude Code GitHub Action to our cloud account

**Goal.** Our workflow runs the Claude Code GitHub Action (`anthropics/claude-code-action@v1`) on its default path, a direct call to the Claude API with an API key. We already have an Amazon Bedrock account and want inference to run there.

**Inference routing.** Each supported provider has one input: `use_bedrock: "true"` selects Amazon Bedrock, `use_vertex: "true"` selects Google Cloud's Agent Platform, and `use_foundry: "true"` selects Microsoft Foundry. We set the first and then follow the provider setup for Bedrock, which the step below doesn't show.

**Cloud authentication.** All three providers use OIDC identity federation instead of a Claude API key. We store no static cloud credentials in the repository, and we drop the `anthropic_api_key` line.

**GitHub authentication.** GitHub operations have their own optional input, `github_token`. We omit it, so the action authenticates as the Claude GitHub App.

**Plugins.** We keep our two optional plugin inputs. `plugin_marketplaces` is a newline-separated list of marketplace Git URLs, and `plugins` is a newline-separated list of plugin names that are installed before execution.

**Resources.** A run consumes GitHub Actions minutes, because the action runs on GitHub-hosted runners, and tokens, which scale with prompt and response length, task complexity and codebase size. We considered an OAuth token, under which runs use a Claude subscription instead of API billing, but that path calls the Claude API directly rather than our cloud account.

```yaml
- uses: anthropics/claude-code-action@v1
  with:
    use_bedrock: "true"
    plugin_marketplaces: "https://github.com/anthropics/claude-plugins-official.git"
    plugins: "code-review@claude-plugins-official"
```